**If I edit the `betas` list on my `anthropic_beta_tunnel_certificate`, does the certificate get recreated? And what if the API starts rejecting one of the values?**

Changing only the `betas` list updates the resource in place, so Terraform does not destroy and re-create it. That list holds extra values for the `anthropic-beta` header. It differs from `tunnel_id` and `ca_certificate_pem`, where a new tunnel or a different certificate replaces the resource.

Should the API stop accepting a value in the list, correct the list in your Anthropic Terraform provider configuration and then run:

```shell
terraform apply -refresh=false
```